# Looking up the state of an MCP proposal

Someone following a Model Context Protocol (MCP) specification proposal may want to know which review cycle it targets, whether it aligns with the roadmap, and what its readiness date is. One record holds those details, along with a link to the proposal, the group sponsoring it, that group's representative, any assigned sponsor, and whether formal review or pre-review was requested. That record is the proposal's entry in the SEP review queue, which MCP release managers maintain.